**Reading a flagged message from the terminal**

Priya administers her company's Claude organization. A review case lists a message ID starting with `msg_`, and she wants to see what was actually sent and answered without writing a program.

The Get Review Item endpoint of the Claude API's beta Compliance API does this. It returns a message that Anthropic flagged for her organization to review, including its request and response. One curl command is enough:

```bash
curl https://api.anthropic.com/v1/compliance/review/items/$ITEM_ID \
    -H 'anthropic-version: 2026-10-21' \
    -H "Authorization: Bearer $ANTHROPIC_API_KEY"
```

She sets `ITEM_ID` to the message ID. A Compliance Access Key needs the `read:compliance_review_items` scope; a key of a parent organization, or of one under it, can use `read:compliance_user_data` or `read:org_audit` instead. If the message was recorded with a user profile, she also sends that profile's `uprof_...` ID in the `anthropic-user-profile-id` header.